`server.mcp_config` is the part of an MCPB manifest that holds the literal `command`, `args` and `env` the host spawns to start a bundled local MCP server. The build-mcpb skill in Anthropic's mcp-server-dev plugin describes two substitutions: `${__dirname}` for paths relative to the bundle, and `${user_config.<key>}` for values set at install time. No prefix is added automatically, so the server reads exactly the variable names written in `env`.

```json
"mcp_config": {
  "command": "node",
  "args": ["${__dirname}/server/index.js"],
  "env": {
    "ROOT_DIR": "${user_config.rootDir}"
  }
}
```